If an outside collaborator reports that the Claude-powered or connector-powered parts of your Claude artifact do nothing for them, that is expected for people invited from outside your organization. Docs differ, since invitees there can have their own Claude work on the doc. The collaborator also can't delete the artifact or upload anything other than images and videos, though they may invite more people. This describes "Editor" access granted to an outsider through a beta email invitation.